**Browsing a nested memory store without walking the whole tree**

*Hello! I'm building a little admin browser for a Claude Managed Agents memory store, with paths nested by team, then project, then topic. I'd rather not traverse everything on the first screen. Is there a setting for that?*

There is: `depth`. A memory store (public beta) is a persistent collection of text files addressed by path, and `client.beta.memory_stores.memories.list` in the Python SDK can walk those paths as a hierarchy. The `depth` parameter bounds how far that tree walk goes.

It pairs well with `path_prefix`, which scopes the listing to one part of the store, such as `"/teams/"` with its trailing slash. Hierarchical listings return directory-like `MemoryPrefix` entries (`type: "memory_prefix"`, only a `path`) alongside the memories, and your browser can render those as folders.